For months, an architecture firm's automation replaced the token for its project-tracking tool without trouble. The developer had created that credential through the Claude Tag API, so the update request was assumed to keep working. After an administrator edited the credential in claude.ai, the job started failing with `400` and `credential_read_only`.

Having added a credential through the API doesn't guarantee that the API can keep editing it. In the Claude Tag API (beta, Claude Enterprise organizations only), a change made in claude.ai can make a Bundle credential that you added read-only, and the API then can't rotate its secret.

The job should first call `GET /v1/organizations/claude_tag/bundles/{bundle_id}/credentials/{credential_id}` and read `read_only`. When it is `true`, the job should alert a person, because read-only credentials are changed in claude.ai.